**Q: `block_binding` on a multi-model Claude API route. Remove it per model, or is it accepted?**

Leave it in. Whether the Claude API accepts the `block_binding` object depends on the request's `thinking` type: it is accepted wherever that type allows it. On every Claude model that runs the preserved-thinking check (the verification that the conversation before a replayed `thinking` block is unchanged), the type that allows it is `adaptive`. So a request to such a model with `thinking` type `adaptive` can carry `block_binding`. When a conversation moves from one model to another, keep both the field and the beta header in place across the switch, and keep sending the same `messages` with their thinking blocks.